**Setting up Amplitude sign-in for Claude Tag. Do I need to type an allowed host myself, and if so, is it amplitude.com?**

You don't have to enter one. With **Sign in to Amplitude as Claude** selected, Claude Tag's connect form displays the MCP server that your sign-in grants access to, `https://mcp.amplitude.com/mcp`, and it sets the connector's allowed host to that server on your behalf. The `amplitude.com` value you have in mind is the preset under **Allowed websites** on the separate API key route. The server shown for sign-in belongs to Amplitude's US data center, so organizations hosted in the EU data center need the API key route instead.